**Changing an existing API key in the Claude API**

To change an API key that already exists in an organization, a caller sends a `POST` to the key's own path under `/v1/organizations/api_keys`, adding only the key's ID. No action word follows the ID, which separates this call from the ones ending in `/enable`, `/disable` and `/revoke`.

```
POST /v1/organizations/api_keys/{api_key_id}
```

The Claude API beta reference names this operation Update API Key.